# Diagnostic walkthrough: Claude Code isn't receiving channel messages

A channel is a Model Context Protocol (MCP) server that pushes messages straight into a Claude Code session, letting Claude react to outside events like a CI result, a monitoring alert, or a chat message. It can be an officially supported channel or one you built. When messages don't arrive, two causes are worth separating.

**Cause A: the server isn't connected.** If `/mcp` shows the server as failed or needing authentication, retry it. From the prompt of an interactive terminal session on Claude Code v2.1.284 or later, one command retries all servers in either state:

```
/mcp reconnect all
```

**Cause B: the server negotiated the newer protocol revision.** On Claude Code's v2 MCP runtime, outside compatibility mode, a channel server that negotiates protocol revision 2026-07-28 has no way to deliver channel messages. Claude Code responds by not registering it as a channel. Keep the server on the earlier handshake by setting `MCP_PROTOCOL_NEGOTIATION` to `legacy`:

```bash
MCP_PROTOCOL_NEGOTIATION=legacy claude
```

The effect isn't limited to the channel server. With `legacy`, Claude Code no longer asks any of your other servers about revision 2026-07-28 either.

Compatibility mode, which Claude Code v2.1.323 or later enters when started with `MCP_SDK_GENERATION=v1`, also uses the earlier handshake for every server. It weakens sign-in checks, though: a sign-in can complete during an authorization server mix-up attack, and credentials can cross the network unencrypted.